**Q: Which likelihood-of-confusion test does the infringement triage use for trademarks?**

No single test is fixed. The ip-legal `infringement-triage` skill in Anthropic's claude-for-legal repository tells Claude to apply the multi-factor test of the applicable circuit and to cite it by name, whether that is du Pont, Polaroid, Sleekcraft or another. The case citations and the logic for picking among those tests live in a different skill, `clearance`, which the triage refers to. Once the test is chosen, Claude is to walk every factor and flag what cuts each way. It does not conclude that confusion is or is not likely.